Two Ruby apps at a gym chain need visibility into their Claude requests: a class-booking app that already calls Claude, and a new membership app about to start. The developer wants a per-request record in both.

OpenTelemetry tracing with the Anthropic Ruby SDK provides a span, a record of one operation, for each request. The install command depends on the `Gemfile`. The membership app doesn't list `anthropic` yet, so it adds the gem:

```bash
bundle add anthropic
```

The booking app already lists it, so it updates:

```bash
bundle update anthropic
```

Either app that doesn't use the OpenTelemetry SDK yet also installs it with a console exporter, which prints spans:

```bash
bundle add opentelemetry-sdk
```

Each app then registers a tracer provider, the OpenTelemetry object that creates spans, before the first Claude call that should be traced.